Single Argument and Multiple Arguments are two slash command patterns in the command-development skill of Anthropic's plugin-dev plugin for Claude Code. Both document their inputs with `argument-hint` and read them through positional placeholders. The single form, meant for file operations and targeted actions, uses `$1`:

```markdown
---
argument-hint: [target]
---

Process $1...
```

The multiple form, meant for workflows, deployments and comparisons, adds `$2` and `$3`:

```markdown
---
argument-hint: [source] [target] [options]
---

Process $1 to $2 with $3...
```